**I've run security scanners for years. My understanding is that Checkmarx Fusion SAST doesn't hand detection entirely to an AI model and still uses deterministic scanning. Correct?**

Yes. Checkmarx Fusion SAST, the detection capability in the Checkmarx application security platform, pairs deterministic scanning with Claude's reasoning, so both contribute to finding vulnerabilities. Checkmarx Fusion is described as a hybrid code security engine. According to Checkmarx's Claude Marketplace listing, the combination is used "to discover the most comprehensive set of vulnerabilities that are exploitable." The wording about comprehensiveness is the listing's own claim about the product.